Image-then-text structure is the preferred ordering for vision prompts on the Claude API: the `image` content block goes first and the question follows it. Vision-capable models such as `claude-opus-5-6` work best this way, much as text prompts improve when long documents come ahead of the query. The ordering is a preference and not a requirement. Images that follow the text, or are interpolated with it, still perform well.